`"output-300k-2026-03-24"`, placed in the `Betas` slice of `BetaMessageBatchNewParams`, gives a Message Batch in the Claude Go SDK a `max_tokens` cap of 300,000. The batch, a set of asynchronously processed Messages API requests, has to be created through `client.Beta.Messages.Batches`. Its requests must name a model that supports the beta, which rules out Claude Opus 5.6 and Claude Sonnet 5.6.

```go
batch, err := client.Beta.Messages.Batches.New(ctx, anthropic.BetaMessageBatchNewParams{
    Betas:    []anthropic.AnthropicBeta{"output-300k-2026-03-24"},
    Requests: requests, // []anthropic.BetaMessageBatchNewParamsRequest
})
if err != nil {
    log.Fatal(err)
}
fmt.Println(batch.ID)
```